A communications specialist drafts press summaries with Claude every day, and a new hire asks him to add her to the team's Claude for Government organization. He wonders whether he is permitted to do so.

His **Account** tab lists his **Role** as **User**. In Claude for Government, a User can use Claude but does not administer anything, which explains why his daily work is fine while adding a colleague is outside his access. Managing an organization's users, seats, and settings belongs to the **Owner** and **Primary Owner** roles. He should send the new hire to the organization's owner, and if he believes that his own role is wrong, the owner is also the person to ask.